**Framework-to-directory map for `anthropics/claude-quickstarts`**

The `anthropics/claude-quickstarts` repository on GitHub pairs Claude Managed Agents (beta) with three chat frameworks, one complete, runnable application apiece:

| Directory | Framework | App |
| --- | --- | --- |
| `managed-agents/chat-sdk` | Vercel's Chat SDK | Research analyst |
| `managed-agents/assistant-ui` | assistant-ui | Spreadsheet analyst |
| `managed-agents/copilot-kit-ag-ui` | CopilotKit with AG-UI | Personal finance assistant |

Each app lets the framework render the chat while a managed session runs the agent loop on the server.